Rashid built an internal plugin that colleagues use through Claude Desktop, which mounts it by path. The plugin lists the tools it wants allowed in `allowed-tools`. After an update that list stopped counting, and Rashid spent an afternoon hunting for a typo.

The explanation is his organization's policy. Its managed settings set `allowManagedPermissionRulesOnly`. Claude Code 2.1.305, released October 20, 2026, changed plugins that Claude Desktop mounts by path so that they no longer keep their `allowed-tools` when the organization's managed settings include that option. The change as released names two conditions together: the plugin is mounted by path by Claude Desktop, and `allowManagedPermissionRulesOnly` is set. Both hold for Rashid, so his next conversation is with the administrator who owns the managed settings.